Mei leads a small web team that already sends single requests to Claude through Amazon Bedrock. She is curious about handing over bigger jobs, such as tracking down bugs, running several coding tasks side by side, or operating a computer.

The "Agents" module of the Claude Academy course "Claude with Amazon Bedrock" is the place to study this. Its lessons are Claude Code in action, Enhancements with MCP servers (MCP stands for Model Context Protocol), Parallelizing Claude Code, Automated debugging, Computer Use, How Computer Use works and Qualities of agents.

Mei's interests map onto specific lessons: Automated debugging for the bug hunts, Parallelizing Claude Code for side-by-side work, and the two Computer Use lessons for operating a computer. Agents is the last module before the final assessment and comes directly after the Model Context Protocol module.